**Graphing Calculator plugin for Claude: what's bundled, and does it connect to anything external?**

Two components are included, and one of them connects to a named host. Under "What's included", the Claude marketplace listing for the Graphing Calculator plugin shows the following items. The first is "Pagespool for gnuplot", which connects to api.pagespool.com. The second is named graphing-calculator, and its description says to use it when someone wants the graph of a formula, such as a line, a parabola or a sine curve. Of the two, Pagespool for gnuplot is the item for which the listing gives a connection address. The plugin as a whole draws the graph of a formula that you type, with zeros, high and low points and crossings calculated and marked.